**`"citations": {"enabled": true}` after the move to `2026-10-21`**

The setting below, placed on a document or search result, is still accepted by Claude API version `2026-10-21`:

```json
"citations": {"enabled": true}
```

It differs from the `citations` array found on `text` blocks. When that array is non-empty and the `text` block is in a `user` message, the request returns a 400 error. The rule reaches `text` blocks inside `search_result` blocks too, so remove the array there as well.